`entra_scope` makes the Claude Office add-in request an access token for a given scope and send it instead of the Entra ID token. The Bearer then carries `aud` equal to the API's App ID URI and `scp` equal to the granted scope. It suits endpoints that are standard OAuth2 protected resources validating `aud` and `scp`, or RFC 8693 token-exchange services. `/.default`, which requests all consented scopes, also works.

```
entra_scope=api://<your-app-guid>/<scope>
```